How much work does a Claude support chatbot take off human agents, and how fast does it finish? The first question is answered by the share of inquiries the bot settles successfully on its own. Teams usually aim for between 70 and 80 percent, adjusted for inquiry complexity, and call the figure the deflection rate. The second is answered by averaging the time from inquiry to resolution. No fixed number applies because issues differ so much in difficulty, but the bot should generally beat human agents. That figure is average handle time, abbreviated AHT.